**Does "AI as an Engineering Leadership Multiplier" go into repeatable processes at all?**

Yes. Among the things the claude.com listing says attendees will learn is how to identify recurring leadership tasks that can be turned into repeatable AI-assisted workflows that compound over time. The skill named there is spotting which of a leader's tasks keep coming back and could become such a workflow. This topic sits alongside others in the same webinar, including synthesizing context with AI and using AI as a thought partner on decisions. The session is dated Oct 8, 2026, and features Sudheer Anne, Head of Engineering, Capital at Stripe, as part of the Guest Lecture: Leadership in Engineering series.